**When a team's practice differs from the textbook method**

A team may handle a task differently from the standard, by-the-book approach, while Anthropic's published role plugins for Claude Cowork and Claude Code begin as generic starting points. The fix Anthropic describes is to edit the instructions inside the plugin's skills, the files of expertise and procedure that Claude uses automatically when relevant, until they reflect the team's real practice. In the README of the anthropics/knowledge-work-plugins repository, this edit goes by the label "Adjust workflows."